**Two jobs that a support chat backend has to cover**

Calling the Claude API for a message is one job, and handling each thing a customer types is another. Anthropic's customer support example assigns a method to each, `generate_message` for the first and `process_user_input` for the second, and puts both in a class that contains all use of the Anthropic SDK. Interface code then only creates the object and passes text to it, as in this Python Streamlit usage:

```python
chatbot = ChatBot(st.session_state)
full_response = chatbot.process_user_input(user_msg)
```

The class is `ChatBot`, defined in `chatbot.py` or the corresponding module of another language.